**AD FS doesn't recognize the gateway's short name**

At a regional utility, Chidi registered the LLM gateway in AD FS with the relying-party identifier `llmgateway`. He typed the same word into the desktop app's audience setting, and it doesn't match the trust.

In Claude Desktop on third-party (3P), the `resource` attribute of the `inferenceGatewayOidc` object sets the access-token audience, and for AD FS it must be one of the relying-party trust's identifiers. A value with no scheme is sent as `https://<value>`, so `llmgateway` goes out as `https://llmgateway`. A plain name or GUID therefore does not match. Chidi adds an `https://…` or `urn:…` identifier to the trust and enters that:

```
bearerTokenType: "access_token"
resource: "urn:example:llmgateway"
```

Users must sign in again after `resource` changes. `inferenceGatewayOidc` is deprecated in favor of `inferenceIdpOidc` but keeps working, with no end date set.